**Q: What does `token-weather` do?**

It draws a live forecast of the context window above the Claude Code prompt. `token-weather` is one of three mods in the anthropics/claude-code-playground repository, next to `blast-radius` and `replay-theater`. Mods are plugins with a hooks module that can change Claude Code's behavior and draw their own UI, and this one uses the space above the prompt for its display. On Claude Code 2.1.287 or later, you can try it for one session from the repository's `claude-code/mods` folder:

```bash
claude --plugin-dir ./token-weather
```

The mod is a personal setup shared as-is, not a recommendation.